# Design note: a reporting schema for Claude organization analytics

**Goal.** We store rows from several of the Claude API's beta organization analytics endpoints in one reporting database. Two columns need care: the product and the plugin identifier.

**Product column.** The column accepts the five canonical Cost & Usage product names that the `product` field uses: `chat`, `claude_code`, `cowork`, `office_agent` and `chat_cowork_unified` (Chat and Cowork unified). An `office_agent` row keeps its per-surface breakdown in `office_metrics`, so the loader stores that object with the row.

The request builder cannot add `group_by[]=product` everywhere. `/apps/chat/projects` has no product dimension, and a `product` entry in `group_by[]` or `filter[]` is rejected there, so the builder omits it for that endpoint. For `/artifacts`, validation allows only the surfaces that create artifacts, namely `chat`, `claude_code`, `cowork` and `chat_cowork_unified`.

**Plugin identifier columns.** Rows from `GET /v1/organizations/analytics/plugins` include three nullable identifier fields, and their meanings are due to shift:

| Field | Now | In a future API version |
|---|---|---|
| `qualified_plugin_name` | Plugin and marketplace name | No change stated |
| `plugin_id` | Duplicate of `qualified_plugin_name` | The plugin's ID |
| `organization_plugin_id` | ID of the organization's own matching plugin | ID moves to `plugin_id` |

**Decision.** We keep one column for the qualified name, filled from `qualified_plugin_name`, and one for the plugin's ID, filled from `organization_plugin_id`. Nothing reads `plugin_id` yet. When we adopt the API version that returns the ID in `plugin_id`, only the mapping for the ID column has to change.